**Freeing room on a full MCP tunnel**

Once the log line `relay reports this tunnel at capacity` shows that a Claude Enterprise MCP tunnel is refusing a tunnel client, shut down a client that isn't needed and keep the count under the tunnel's maximum. Running right at the limit on Helm calls for a different rollout strategy when it can't be avoided. Otherwise, Helm users have a direct way to free room: reduce `gateway.replicaCount`, then apply that change.